**I already have an MCP tunnel running for our Claude Enterprise org. What does it take to put a second internal MCP server behind it?**

It takes two pieces of work. First, you add a route to the tunnel stack, the software you run on your own cluster or host. The route maps a name to the new server's internal address. Second, someone with the Owner or Primary Owner role adds a custom connector for that server in claude.ai. The existing tunnel keeps serving, and the new server joins it as another route.

Check what exists before you begin. When the server already has a route on the tunnel and lacks only a connector, skip the route work and have an Owner or Primary Owner add the connector.